Did Threads generate meaningful conversation, or only passive views or likes? One of the six skills in a Claude marketplace plugin from Automations.app exists to assess that question. The plugin, which provides analytics skills for Threads, is Threads Insights - Automations.app, and the skill that makes the assessment is `threads-conversation-quality`.